Retrieving a Managed Agents memory on Amazon Bedrock returns its text by default, whereas listing, creating or updating memories does not. The difference comes from two response modes in the beta memory store API: `full`, which includes the `content` of a `memory` or `memory_version`, and `basic`, which does not. Retrieve operations start from `full`, while list, create and update operations start from `basic`. A caller picks the mode for a request with the optional `view` query parameter.